**Q: I'm using thinking on the Claude API, but the code reviews I get back feel superficial. Should I add "reason through this step by step" to the prompt?**

Not as your first move. Thinking already does the step-by-step work, so begin without that instruction. When answers come back shallow, follow this order:

1. Raise effort, which sets how many tokens Claude spends on the whole response, including how often and how deeply it thinks.
2. After that, steer the thinking from the prompt.

For your code reviews, that means testing a higher effort level before you edit any prompt wording, and turning to the prompt only if the reviews still lack depth.